Reasoning effort can be chosen per subagent in the TypeScript Agent SDK. Five named levels exist (`"low"`, `"medium"`, `"high"`, `"xhigh"`, `"max"`), an integer is accepted too, and the value goes in `effort`. An agent's memory source is also set per agent, with `'user'`, `'project'` or `'local'` given to `memory`. Both belong to `AgentDefinition`, the configuration object for a programmatically defined subagent, and either can be left out.

```typescript
const agent: AgentDefinition = {
  description: "Use for debugging failures",
  prompt: "You debug failing code.",
  effort: "high",
  memory: "project"
};
```